**Telling prompts from tool results when saving checkpoints in Python**

Saving the UUID of every user message would mix real restore points with tool results, which can't serve as file checkpoints in the Claude Agent SDK. Only the prompts that your app sends to start a turn count. With checkpointing enabled and `replay-user-messages` set, Python code separates them through four tests: the message is a `UserMessage`, it has a `uuid`, its `tool_use_result` is `None`, and its `parent_tool_use_id` is `None`.

```python
async for message in client.receive_response():
    if (
        isinstance(message, UserMessage)
        and message.uuid
        and message.tool_use_result is None
        and message.parent_tool_use_id is None
    ):
        safe_checkpoint = message.uuid
```